`GET /v1/organizations/external_storage` is the Admin API request for finding an External Storage, Anthropic's record of a bucket, that your organization has already created for Enterprise Frontier Safeguards (beta) customer-owned storage. Use it when registering a Google Cloud bucket fails with `error.details.error_code` set to `storage_already_registered`. That code means your organization registered the same bucket earlier, so locate its External Storage and continue setup with that `id`.